Saying "we" in place of "the system" or "the process" is how a customer reply takes responsibility when that is appropriate. A good reply also recognizes the customer's situation ahead of offering solutions, always gives a clear next step or call to action, and avoids overpromising, misleading or burying bad news in jargon. Frustration calls for empathy before anything else, while excitement calls for enthusiasm. These rules come from the core principles of the /draft-response skill in Anthropic's customer-support plugin.